**How installation settings resolve for one member**

Installation settings on an organization-owned Claude Enterprise plugin exist at two levels: one organization-wide setting, and one setting for each role-based access control group. The Plugins API rules then pick a single value per member. Someone who belongs to no group holding a setting gets the organization-wide value. Someone in one or more groups that hold a setting gets the most permissive of those group settings instead. The ranking from most to least permissive is `required`, `auto_install`, `available`, `not_available`.